**Where's the tag value on each row? I expected a flat `cost_code` field.**

It is nested inside the row's `group`: first `tags`, then `claude_apps`, then your tag key. A Usage and Cost Analytics API report grouped by `tags.claude_apps[cost_code]` returns a `group` like this:

```json
{ "tags": { "claude_apps": { "cost_code": "CC-4410" } } }
```

In the Python SDK, with `rows` returned by `client.beta.organization.analytics.cost.list`, read it this way:

```python
for row in rows:
    tags = row.group.tags or {}
    cost_code = tags.get("claude_apps", {}).get("cost_code")
    print(f"{cost_code}: {row.cost.amount} cents")
```

Swap `cost_code` for your own tag key and keep `claude_apps`. Expect one row for usage with no value as well. This grouping across projects, chats, and sessions is in beta for eligible Claude Enterprise organizations.